**Getting Voyage embeddings over HTTP**

Embeddings can be requested from Voyage AI without the Python package by sending an HTTP POST. The body is a JSON object with `input` (one text string or a list of them) and `model`, plus `input_type`, `truncation` and `encoding_format` if wanted. The API key is required in the header, and the `curl` example in Anthropic's Claude Cookbooks embeddings guide sets two headers:

```bash
-H "Content-Type: application/json" \
-H "Authorization: Bearer $VOYAGE_API_KEY" \
```

The address that receives the request is `https://api.voyageai.com/v1/embeddings`.